**What Ctrl+Alt+C and Ctrl+Option+C do in Excel**

Pressing Ctrl+Alt+C on Windows brings up Claude's sidebar, and on a Mac the matching combination is Ctrl+Option+C. The Mac version begins with Ctrl, not Cmd. Both shortcuts open Claude for Excel, the tool for understanding, fixing and extending a workbook in plain language. It is installed from the Claude for Microsoft 365 listing on Microsoft AppSource and comes with every paid plan.